Getting a missing address added is the next move when you can't reach a listed network and an IP allowlist (beta) is blocking you. Look for someone who meets two conditions: they are connecting from a network on the list, and their role can edit it. That role is admin or owner for Claude Platform. For Claude Enterprise, skip the admins, who can't change the list, and ask an owner or primary owner.